The Admin API is also the API behind user management for a Claude Enterprise organization, the kind of organization used for Claude apps such as claude.ai. User management there covers two things from code: members and groups. Each member holds one organization role, such as primary owner, organization owner or user. Groups connect members to custom roles and belong to the parent organization, which holds the company's linked organizations.